A computer science student has been told by her study group to try a terminal-based coding assistant on a bug in their class project. She expects a long setup and asks what she actually has to type.

The tool is Claude Code, Anthropic's command line tool for agentic coding. Anthropic's article "Fix software bugs faster with Claude," dated October 28, 2025, says it is installed with a single command:

```
npm install -g @anthropic-ai/claude-code
```

She runs that line in her terminal. To launch the tool in her project afterward, the same article gives this command:

```
claude
```

The installation is one step, but it is not the only condition. The article states that besides npm installation, Claude Code requires the Claude API or a Claude subscription.